The accumulate-and-reconcile pattern, which buffers live-preview text in Claude Managed Agents (beta) and swaps it for the finished (buffered) event, depends on two guarantees. First, joining an event's deltas in arrival order, keyed by `(event_id, index)`, produces a prefix of `content[index].text` in the buffered event. It may fall short of the whole text, because deltas can be shed under load. Second, one connection emits no more than one `event_start` for a given `event_id`, and the buffered event is the last thing it delivers for that `id`.